**Q: I saw a command called `mcpdo` mentioned alongside the MCP Inspector. What is it, and is it a separate tool?**

`mcpdo` is an experimental command-line client for MCP (Model Context Protocol) servers. It isn't a separate package: it ships as a second bin inside `@modelcontextprotocol/inspector`, next to `mcp-inspector`.

Its distinguishing trait is that it connects to a server once and keeps that connection open. After connecting, you can run many commands against the same server from any shell, much as `ssh-agent` keeps your keys loaded between SSH sessions:

```bash
mcpdo connect my-server
mcpdo @my-server tools/list
```

The second command reuses the connection that the first one opened, and it could just as well come from another terminal window.